**Drafting the internal notice after a connect token leak**

A platform lead has to tell MCP server teams what to expect. The tunnel is a research preview MCP tunnel in Claude Enterprise, and its page says "Use connect tokens for this tunnel." A connect token was pasted into a shared ticket.

**Confirm the path before writing.** On such a tunnel, or one that shows a **Beta token**, the standard leaked-token steps fit when the exposure is something other than the Beta token, a Tunnels API key, a cluster, a host or an Owner's account, and no compromise case applies. A matching compromise case would mean following the procedure for a compromised MCP tunnel instead. Here only the connect token was exposed, so an Owner revokes it.

**Draft sentence:** "The token is revoked, so the incident has no further effect."
**Revision:** "Requests may still fail for a while. Anyone who connected with the token can keep taking requests until its open connections end, which happens within about 5 minutes, or within 1 hour during an outage of Anthropic's token check."

**Draft sentence:** "An attacker may have read your traffic."
**Revision:** "A person holding only this connect token could take requests meant for your MCP servers but could not read them."

**Draft sentence:** "Our hosts are unaffected."
**Revision:** "Each cluster or host that used the revoked token is disconnected until it receives a new one."

The second revision keeps the word "only" on purpose. If the investigation later shows that something beyond the token could be exposed, the lead revisits both the notice and the choice of procedure.